For Claude to help a mobile team with its code and a platform team with theirs, all from inside Slack, it needs access to each team's GitHub repositories. That access comes from a Claude Tag Bundle and follows the Bundle to wherever it has been attached in Slack. Claude Enterprise organizations can maintain a Bundle's repositories from their own tooling with the beta Claude Tag API.